Court mode of the `status` skill, in the legal-clinic plugin of Anthropic's anthropics/claude-for-legal repository, drafts a formal status report whose reader is a judge or clerk. The document is often a report the court has ordered or a statement in advance of a status conference. It includes a brief procedural history, the current status of discovery, motions or settlement, the matters still outstanding, and proposed next steps or scheduling.